**Q: My MCP server exposes dozens of tools and I want Claude to have just two of them. What's the cleanest setup?**

Combine a server-wide default with targeted overrides. In the Claude beta Messages API, an `mcp_toolset` has `default_config`, which applies to every tool from that MCP server, and `configs`, a map of overrides whose keys are tool names. Each accepts two optional booleans: `enabled` and `defer_loading`.

```json
{
  "type": "mcp_toolset",
  "mcp_server_name": "tickets",
  "default_config": {"enabled": false},
  "configs": {
    "search_tickets": {"enabled": true},
    "get_ticket": {"enabled": true}
  }
}
```

Here the default switches everything off, and the two named entries switch those tools back on. The reverse also works: leave the default enabled and disable individual tools in `configs`.